**Finding the results of an attack surface analysis**

To see what an attack surface analysis produced, a user of the Claude Security plugin for Claude Code looks in the folder where Claude Code was started. A directory named `CLAUDE-SECURITY-<timestamp>/` holds the same report files that a scan writes, and every stage gets a folder for its report, full lists and evidence. One file shows whether the run is `verified` or `unverified`, gives the reason in the second case, and has a Coverage section on what each stage omitted. That file, the one to read, is `CLAUDE-SECURITY-RESULTS.md`.